**My UGC ad is three generated segments joined together. I figured I'd caption each segment with QuickDesign as it finishes and stitch them afterwards. Is that the intended order?**

No, the intended order is the reverse. For multi-segment UGC (user-generated content) pipelines, the quickdesign skill in anthropics/claude-plugins-community tells Claude to generate the video clean, with no subtitles from the Seedance video model, and then to run `quickdesign video subtitle` on the final concatenated video. The individual segments are not subtitled.

The reason is timing. Captioning the joined file keeps the timing continuous and avoids captions restarting at each segment cut.

```bash
quickdesign video subtitle ./final.mp4 -o ./final-subbed.mp4 --wait
```